In the 400 error `messages.N.output_config: Extra inputs are not permitted`, `N` is the position of a `role: "system"` message within `messages`. On Amazon Bedrock (`bedrock-runtime`), InvokeModel can return this error when that message sets `output_config.effort` but a requirement of per-message effort is unmet. Per-message effort, a beta that changes Claude's effort mid-conversation, requires the `mid-conversation-output-config-2026-07-01` beta on the request and a model that supports the feature on `bedrock-runtime`.